**Senior backend dev, new to this platform. Our internal dashboard has to reflect every state change of our Claude Managed Agents sessions. Can I drop polling entirely once webhooks are set up?**

Keep a reconciliation path. Webhooks, the signed HTTPS POSTs that Anthropic sends when a resource changes state, can miss you in several ways. An event is silently dropped after at most three failed attempts. Events emitted before you subscribed to their type are never delivered, and events emitted while your endpoint was disabled are not replayed.

Use webhooks for prompt updates, and when every transition counts, also list or fetch the resources and compare them with what you have stored. For one session in the Python SDK, where `session_id` is an ID you saved:

```python
session = client.beta.sessions.retrieve(session_id)
```